**Q: The work I want to hand to a Claude Code project depends on an MCP server. How do the cloud threads get at it?**

Through the connectors on your claude.ai account. Cloud threads, the worker sessions that a Claude Code project (public beta) runs in the cloud, can use those connectors, with one condition: a connector is available only if the network access of the thread's cloud environment allows it. Before creating the project, open claude.ai/customize/connectors and confirm that the MCP server shows as connected. Don't count on a repository's `.mcp.json` to supply it, because cloud threads don't start with the servers listed there.